The athletedata plugin for Claude connects Garmin, WHOOP, Oura, Apple Health and 40+ apps, according to its listing in the Claude marketplace. The listing gives two purposes for these connections. Claude can analyse the user's training, sleep and HRV (heart rate variability), and Claude can send workouts straight to the user's watch.